**Can the browser use SDK stream helpers like `finalMessage()` while the Claude API key stays on my server?**

Yes. Claude's TypeScript SDK can relay a stream from server to browser, and you don't have to invent a wire format. The server, which makes the API call, returns the stream as a response body:

```typescript
// server: stream comes from client.messages.stream(...)
return new Response(stream.toReadableStream());
```

The browser rebuilds it from `res`, the response your server sent, with no API key involved, and gets `.on("text")` and `finalMessage()`:

```typescript
import { MessageStream } from "@anthropic-ai/sdk/lib/MessageStream";

const stream = MessageStream.fromReadableStream(res.body!);
stream.on("text", (text) => console.log(text));
const message = await stream.finalMessage();
```

Be aware that the relay forwards every event, thinking and tool calls included. If users shouldn't see those, have the server send only the text.